**Q: If I add a constant to Anthropic's Rust SDK and never document it, it isn't really public API, right?**

It is public if users can reach it. The CLAUDE.md file in the anthropic-sdk-rust repository counts anything a user can reach without going through a private or internal name as public, whether or not it is documented. For that reason new things start private and are made public on purpose. The test is whether users need the name. A helper (hand-written public code built on the generated client), a constant or an option that only the SDK itself uses stays private, even when exposing it would be convenient, because every public name has to be supported from then on.